The example feedback synthesis prompt for Claude Cowork is run with a working folder of customer feedback files selected, and it produces a one-page brief. It reads:

```
Read this folder plus the #product-feedback Slack channel and the open Zendesk tickets tagged feedback. Cluster everything into 5 to 7 themes, count how often each shows up and how severe it is, pull the best verbatim for each, flag which map to a Linear roadmap item versus net-new, and write a one-page Voice of Customer brief for roadmap review.
```

A verbatim here means a customer's exact words.